Sequential execution is what a session's tool calls get from an `ant` CLI worker out of the box in self-hosted Claude Managed Agents (beta): only a single call is allowed to run at any moment. Concurrent execution is opt-in, and it follows the rules that apply in the SDK. You opt in by giving a number higher than `1` to `--max-concurrent-calls`. With an `--on-work` script, the setting takes effect on `ant beta:worker run` only, not on `ant beta:worker poll`.